**Why message order is lost for system instructions sent via an OpenAI SDK**

Take a chat with one system message at the start and a developer message after the fifth turn. Sent to Claude with an OpenAI SDK, the two are pulled out, joined together, and delivered as one top-level `system` field, so the later message no longer has its place in the dialogue. This is called hoisting, and Anthropic's OpenAI SDK compatibility layer applies it to all system and developer messages. Applications that need mid-conversation system messages, or prompt caching, have to use the native Claude API.